**Q: New to this, so sorry if it's obvious. When somebody kills a Claude Code key or token, is there a log entry for it? And would the secret itself be sitting in that entry?**

There is an entry, and the secret is not in it. The Claude Compliance API's activity feed (`GET /v1/compliance/activities`) has an activity of type `claude_code_credential_revoked`, whose object is named `ClaudeCodeCredentialRevoked`. It records that a Claude Code credential was revoked, and it covers four kinds: runner pool keys, agent proxy keys, runner tokens and session tokens. The credential itself is never recorded in the activity.

To list only these events, filter by type:

```
GET /v1/compliance/activities?activity_types[]=claude_code_credential_revoked
```